Last week the developer of a furniture assembly helper marked its long instruction text for reuse. Her manager now asks whether the change did anything, and so far her only evidence is that the C# app still returns answers.

Each response from the Claude C# SDK carries the evidence. For prompt caching, two fields of the response's `Usage` are the ones to inspect: `CacheCreationInputTokens`, for input tokens put into the cache, and `CacheReadInputTokens`, for input tokens read from it. A cache hit shows up in the second field.

```csharp
Console.WriteLine($"created: {response.Usage.CacheCreationInputTokens}");
Console.WriteLine($"read: {response.Usage.CacheReadInputTokens}");
```

Logging both values over several requests that share the same cached text tells her whether later calls are reading from the cache or only creating entries.